Structured outputs make Claude's response follow a JSON schema sent with the request, and they are supported on four Sonnet models and two Haiku models. The Sonnet model IDs are `claude-sonnet-5-6`, `claude-sonnet-5-5`, `claude-sonnet-5` and `claude-sonnet-4-6`. The Haiku model IDs are `claude-haiku-5-5` and `claude-haiku-4-5-20251001`, the second of which includes a date suffix.